**Isolating a self-hosted worker and setting its shell environment (Python)**

A container or comparable isolation boundary under your control is the recommended home for a managed agent's self-hosted worker built with the Anthropic Python SDK's beta APIs. Setting a workdir is not enough: it confines the file tools, while shell commands execute on the host without restriction through the toolset's `bash` tool. Those commands also start without the `ANTHROPIC_*` variables that the runner process has. The place to define the shell's environment is the `env` argument, as in `AgentToolContext(env=...)`.